**Q: Last I checked, a PostToolUse hook in Claude Code could only rewrite the output of MCP tools. That's still the limit, isn't it?**

No, that limit was lifted in Claude Code 2.1.121. A PostToolUse hook is a hook that runs after a tool has been used, and it can replace the tool's output through the field `hookSpecificOutput.updatedToolOutput`. Before 2.1.121, replacing output this way worked only for MCP tools, so your recollection matches the older behavior. Since 2.1.121, PostToolUse hooks can replace tool output for all tools, whether or not the tool comes from an MCP server.